The Batch API and Priority Tier are two parts of Claude Platform that fast mode does not work with. Fast mode, which raises output tokens per second by up to 2.5x when a Messages API request sets `speed: "fast"`, is not available for work submitted through the Batch API. It is likewise not available with a Priority Tier commitment.